**`be ambitious` in Claude Code prompts**

The phrase `be ambitious` tells Claude in Claude Code to build the fuller version of a request, with edge cases handled and the natural follow-on included. It helps because Claude tends to read a request conservatively and produce the smallest thing that satisfies it.

```text
build the settings page from the mockup. be ambitious: empty and error states, the save flow wired up, keyboard navigation, not just the layout
```

The phrase communicates scope, which only the person asking knows. It is not an instruction about how hard Claude should think.